**Apple's Foundation Models framework**

Apple's Foundation Models framework gives developers native access to models from Swift. According to Anthropic's June 8, 2026 announcement of Claude support for the framework, it can return typed Swift values through a feature called guided generation, and doing so can take as few as three lines of code. Anthropic also described the framework as very easy to use.